**Decision Guide: Is the Zoom Recording Download Pipeline the Right Fit?**

The general skill of the partner-built Zoom plugin for Claude, in the GitHub repository anthropics/knowledge-work-plugins, contains a use case named the Recording Download Pipeline. These questions help decide whether it matches your project.

**Do you want Zoom Meeting cloud recordings in your own storage?** That is what the pipeline does. It downloads them automatically to S3, GCS, Azure Blob or another store, using webhooks and the Zoom REST API. The plugin presents it as a fit for compliance, for cost management, or for connecting recordings to media workflows you already run.

**Do you need recordings written straight to S3, without a download through Zoom servers?** If so, this pipeline is the wrong choice. That behaviour belongs to Video SDK BYOS (Bring Your Own Storage), which the plugin explicitly says the pipeline is not. Turn to the plugin's `zoom-video-sdk` skill for true BYOS.

**Can you meet the prerequisites?** You need cloud recording enabled, a webhook endpoint to receive Zoom's events, a storage bucket (S3, GCS, Azure or similar) and the `recording:read` scope.

**Will some recordings be very large, with S3 as the destination?** Then follow the plugin's chunked upload example. It passes two options to the `Upload` class from `@aws-sdk/lib-storage`:

```javascript
queueSize: 4,              // Concurrent part uploads
partSize: 10 * 1024 * 1024 // 10MB parts
```

With these settings the file is sent in 10 MB parts, with four concurrent part uploads, and a listener on the `httpUploadProgress` event logs the upload's progress.